Raw data that will be processed asynchronously needs a reference taken on it in the Zoom Video SDK for Linux, and that reference is given back once the work is finished. The app first confirms that a reference can be added, adds it ahead of queuing the data, and releases it afterwards. In the video-sdk/linux skill of the partner-built Zoom plugin (anthropics/knowledge-work-plugins), those three steps are `CanAddRef()`, `AddRef()` and `Release()`, called on the raw data pointer `data`.

```cpp
if (data->CanAddRef()) {
    data->AddRef();
    // Queue for processing
    data->Release(); // When done
}
```